`inflation_curve` and `credit_curve` are two search-then-calculate curve tools on LSEG's LFA MCP Server. With `inflation_curve`, the search is by country or currency, and the calculation gives inflation breakeven rates and real yields; it shares the `~~ir-curves` category with `interest_rate_curve`. With `credit_curve`, in the `~~credit-curves` category, the search is by country and issuer type (Corporate, Sovereign, Agency, etc.), and the calculation gives the credit spread term structure.